An administrator or IT staff member bringing Anthropic's agentic coding tool to a whole organization will look for guidance on setting it up, governing it, and rolling it out. Guides for those three topics exist for Claude Code, and Claude Academy directs readers to them through its "For admins and IT" entry.